**When MCP authorization work moved to one venue**

Model Context Protocol (MCP) authorization discussion was consolidated on 2026-08-17. That change absorbed the separate `#auth-wg-*` Discord channels and the Enterprise-Managed Authorization IG, made calls follow an agenda, and added feedback on SEP proposals to the scope. A later edit, dated 2026-11-10, made the wording on who sponsors SEPs defer to the SEP guidelines. Both were revisions to the charter of the MCP Authorization Interest Group, first chartered on 2026-06-02.